**Who writes which control: a role-by-role sequence**

Anthropic's "The AI-native SDLC playbook," written by Louis Claxton and dated August 21, 2026, assigns the review policy and the approval gates of its Deploy stage to different people. The work can be read as a series of handoffs.

**The tech lead sets the review policy.** It lives in REVIEW.md. The playbook's sample calls for three passes, with every finding tagged by the pass that raised it. Bugs covers logic errors, broken edge cases and subtle regressions. Security covers injection risks, authentication gaps and PII in logs. Compliance checks the change against spec.md, plan.md and the design principles.

**The same file controls noise.** Only a finding that would break behavior, leak data or breach a policy earns the label Important, while style and naming count as nits (minor findings). No more than five nits are reported in one review, and the rest are given as a count. Generated files, under `src/gen/` in the sample, and anything CI already enforces are skipped.

**Leadership names the gates.** Engineering leadership works with change management and compliance to list the human approvals that must survive. The playbook's examples are change management sign-off, release authorization and edits to protected paths.

**The platform engineer encodes them.** Each listed gate becomes a hook, a script that runs before Claude acts. When a hook blocks something, Claude's output should carry both the reason and the route to approval.

**Measurement follows.** Every hook decision goes to the OpenTelemetry export with a timestamp and an allow or block verdict, which exposes the leading indicator of time spent waiting at each gate. The lagging indicator comes from the incident tracker and compares gate violations reaching production before hooks with those after.